**Upgraded my executor and now the request is rejected**

*Things ran fine with `claude-sonnet-4-6` as the main model and `claude-opus-4-6` advising. I changed only the main model to `claude-sonnet-5` and got a 400. Why would the advisor care?*

The Claude API advisor tool (beta) checks the two models as a pair. The advisor (the tool's `model`) must be at least as capable as the executor (the request's top-level `model`), and an invalid pairing returns `400 invalid_request_error`. `claude-opus-4-6` is a valid advisor for `claude-sonnet-4-6`, but it isn't valid for `claude-sonnet-5`. Move the advisor up as well, for example to `claude-opus-4-8` or `claude-opus-5-5`:

```json
{"type": "advisor_20260301", "name": "advisor", "model": "claude-opus-5-5"}
```

Because the rule is "at least as capable," `claude-sonnet-5` may also advise itself.